**The `stop_details` field on a Claude Sonnet 5.6 refusal**

`stop_details` is the part of a Messages API response that can name the refusal category when the safety classifiers of Claude Sonnet 5.6 decline a request. Java and PHP spell it `stopDetails`, while C# and Go spell it `StopDetails`. For applications that opt in to default fallback, the named category decides which model retries the request. Because these classifiers can refuse requests that earlier models answer, test the stop reason first and read the content only afterward. A refusal is marked by this value:

```json
"stop_reason": "refusal"
```